Listing the requested model as its own fallback fails on the Claude API, and so does listing a model that your account can't access or one missing from the requested model's permitted set. In the server-side fallback beta, which retries refusals on the models given in `fallbacks`, all three mistakes return a 400 `invalid_request_error` that begins `'{entry}' is not a valid fallback target for '{model}'`. To pick a valid target, call `GET /v1/models/{model}` with the beta and read `allowed_fallback_models`.